**Q: I keep seeing "ADX Studio" mentioned with Netomi. I figured it was just a nicer chat widget, since that's what they were known for. Is that right?**

No, it reaches well beyond the chat window. ADX Studio is Netomi's Agentic Digital Experience product, ADX for short, and it lets a brand's whole website adapt to each customer as that customer browses while keeping to the brand's policies. Puneet Mehta, Netomi's Founder and CEO, presents ADX as a new category. In his description, the enterprise sets the direction, and the experience then takes shape around each customer as they explore the site.